**Why structured JSON appears unvalidated mid-stream in the Claude Agent SDK**

An application that asks a Claude Agent SDK agent for typed JSON may see fragments of that JSON before the run finishes. The fragments arrive as `input_json_delta` chunks belonging to a tool call and carry no validation, while `structured_output` on the final `ResultMessage` receives nothing but the validated result. This happens when partial messages are enabled, meaning the SDK emits incremental stream events during generation. The setting responsible is `includePartialMessages` in TypeScript and `include_partial_messages` in Python. In a TypeScript options object, it looks like this:

```typescript
options: {
  includePartialMessages: true,
  allowedTools: ["Read", "Bash"]
}
```